**Worked Example: Sizing a Zoom Meeting SDK Container for 720p**

A developer embeds a meeting with the Zoom Meeting SDK for Web and wants 720p in speaker view. The HD Video Resolution guide in the partner-built Zoom plugin says that HD quality depends on container size, bandwidth, SharedArrayBuffer support and concurrent stream limits. This example works through size, because resolution follows the rendered container and drops automatically when the container is too small.

The developer passes `videoResolution: '720p'` to `ZoomMtg.init` (the alternative is `'1080p'`) and adds the guide's responsive container:

```html
<div id="zoom-container" style="width: 100%; max-width: 1280px; aspect-ratio: 16/9;">
  <!-- SDK renders here -->
</div>
```

Suppose the page layout leaves the container at 960 × 540. The guide's check then logs its warning, since width is under 1280 and height is under 720:

```javascript
const container = document.getElementById('zoom-container');
const rect = container.getBoundingClientRect();

if (rect.width < 1280 || rect.height < 720) {
  console.warn('Container too small for 720p - video will be downscaled');
}
```

At 960 × 540 the container clears the 360p threshold (480 × 270, 600 kbps) but misses 720p (1280 × 720, 1.2-1.5 Mbps). The remedy is the recommended speaker size of 1280 × 720, which fits Component View's Speaker range of 240 × 135 to 1440 × 810 at 16:9.

Other layouts have their own figures. Gallery view spans 720 × 411 to 1440 × 720 at 16:9, and 720 × 411 is the recommended minimum for 720p there. Ribbon view spans 240 × 135 to 316 × 720 with a variable ratio. For 1080p, the guide lists 1920 × 1080 and 2.5-3.0 Mbps, recommended for speaker view only.